OTLP is the OpenTelemetry Protocol, and accepting it is what qualifies a platform to receive OpenTelemetry traces of Claude requests. A trace is the full record of one request through a system, and both the Claude API and the Anthropic SDK can produce them. Anthropic names partners such as Datadog, Honeycomb and Langfuse, but those names are examples of platforms that accept OTLP. They do not mark the limit of where traces can go.